An `mcp_servers` entry describes one remote MCP server for the Claude Office add-ins on a third-party platform, using four fields. `url` is required: it is the server's MCP endpoint as an `https` URL, and every MCP request goes to it as a `POST`. The optional `label` is the name in the "Connectors" menu and defaults to the URL's host and path. Optional `headers` are names and values sent with every MCP request, such as a static API key. `discover`, also optional, controls OAuth sign-in.

```json
{
  "url": "https://tools.example.com/mcp",
  "label": "Internal tools",
  "headers": { "X-Api-Key": "sk-tools-xxxxx" }
}
```